**Capabilities page switches and running sessions**

The Capabilities page of the Claude Console, at platform.claude.com/settings/capabilities, lets an administrator disable web search or turn off web fetch for the organization. These settings reach into Claude Managed Agents sessions (beta header `managed-agents-2026-04-01`). With web search disabled, each `web_search` call hands the agent an error result. With web fetch off, `web_fetch` calls do the same. Neither switch ends the session, which keeps running after the error result is delivered.